**Q: Claude Code ran `lsof` and `printf` without asking my permission. It used to prompt. Did I misconfigure something?**

Probably not. Both commands joined the bash auto-approval allowlist, the set of shell commands that Claude Code approves automatically, in March 2026.

Version 2.1.71 (March 7, 2026) added `fmt`, `comm`, `cmp`, `numfmt`, `expr`, `test`, `printf`, `getconf`, `seq`, `tsort`, and `pr`.

Version 2.1.72 (March 10, 2026) added `lsof`, `pgrep`, `tput`, `ss`, `fd`, and `fdfind`. That second batch was meant to reduce permission prompts for common read-only operations.

Your `printf` change therefore dates from 2.1.71 and your `lsof` change from 2.1.72.